**My UI badge shows the requested model, but the fallback finished the reply. Fix?**

*Streaming from the Claude API with the server-side fallback beta. The badge is set from the first event.*

Update the badge later in the stream. `message_start` has already gone out, naming the model you requested, by the time a fallback happens partway through. It therefore can't reflect the switch.

The model that answered is in the `fallback` block, under `to.model`. Read it from the last `fallback` block in the response. In practice, set the badge from `message_start`, then overwrite it with `to.model` each time a `fallback` block arrives, so the final value comes from the last one.